A `pip` or `git` command in a task may reach the network without using the proxy that your PAC (proxy auto-configuration) script names. Running on Linux explains it, because task commands there make direct connections. On macOS or Windows, the PAC rules hold only as long as the sandbox has a copy of the script. These are the rules of the sandboxed shell, the isolated environment for task commands in Claude Desktop on 3P. Whichever platform you use, `allowedEgressHosts` keeps applying within the sandbox, ahead of any proxy.